**Uploading a Buffer to the Claude API from TypeScript**

*Bytes in memory, no file on disk. How do I upload them with `@anthropic-ai/sdk`?*

Wrap them with `toFile`, a helper exported by the Anthropic TypeScript SDK. It turns a stream, a `Buffer` or a `Uint8Array` into a value that `client.files.upload()` accepts. Remember to `await` the call. The data goes first, and an options object in the third position sets the content `type`.

```typescript
import fs from "node:fs";
import Anthropic, { toFile } from "@anthropic-ai/sdk";

const client = new Anthropic();

// From a Buffer
await client.files.upload({
  file: await toFile(Buffer.from("my bytes"), "file", { type: "text/plain" })
});

// From a stream
await client.files.upload({
  file: await toFile(fs.createReadStream("/path/to/file"), undefined, {
    type: "application/json"
  })
});
```

A `Uint8Array`, such as `new Uint8Array([0, 1, 2])`, goes in the same place as the `Buffer`.